**Q: What do "Design systems" and "Motion" do in the Claude Enterprise role editor? I'm guessing Motion is part of the design system feature?**

They are listed as two separate capabilities in Claude Enterprise custom roles, and each one is toggled on or off for a role. Design systems lets members create and edit design systems. Motion lets members make short motion pieces, which play in place and can be exported as video.

If a group maintains your design systems, grant Design systems in that group's custom role. If a group needs short motion pieces it can export as video, grant Motion. As with other capabilities, a custom role can't grant a feature that is disabled at the organization level, and it only affects members whose role is "Custom."